**After the funder call: notes and a thank-you**

*Call's done and I have a page of messy notes. I thought Claude for Nonprofits only helped with the prep. Anything for follow-up?*

It covers the follow-up too. The /donor-and-funder-relations skill, the same Claude for Nonprofits skill in Claude Cowork that prepares a brief before a funder call, also works once the call is over. Share your notes from the conversation, and Claude does two things with them: it writes the notes up, and it drafts the thank-you note to the funder. The note is a draft, so read it over before you send it.